**Can I just swap in a key from the session's own organization?**

*A call from my Managed Agents `limited` sandbox fails because the key belongs to a different Claude organization. The quickest fix seems to be dropping in our own key. Fine?*

No. Anthropic warns against that fix for Claude Managed Agents (beta): don't replace another organization's key with an API key from the session's organization, meaning the organization that runs the session. The warning covers access tokens from the session's organization as well. Find the Claude API calls that the restrictions on `limited` networking cloud sandboxes affect, and move them out of the sandbox. When a call can't be moved, check whether you can trust the organization that owns its credential.